`VectorDB` is a class defined in `vectordb.py` in the Retrieval Augmented Generation (RAG) cookbook of Anthropic's claude-cookbooks repository, and the cookbook's evaluation README describes it as necessary for RAG. The end-to-end Promptfoo evaluation reuses it. That evaluation's prompt functions, which return a prompt for Promptfoo to send, are written in Python, and using Python is what allows the class to be reused.